**Q: Who revokes the old CA, and at what point? I'm the engineer running a certificate option change on our Claude Enterprise MCP tunnel, but I'm not an Owner.**

An Owner does it, meaning someone with the Owner or Primary Owner role, so arrange their time in advance. The revocation is part of removing the first install, whether that removal happens early (before the second install is set up) or after the second install passes the setup page's tool call test. It's also conditional: the Owner revokes the first install's certificate authority (CA) only if nothing else uses it. Revoking a CA that is in use makes requests fail, so leave it active when another install still depends on it.